If a user's question appears above a long, unchanging reference text in a Claude API request, the start of the prompt differs on every call. Moving the reference text to the top and the question below it puts the stable material where prompt caching can use it, which is the static-first ordering. The model now reads the same material in a different sequence, so the prompt is no longer the one previously tested. An eval run on the new order shows whether the answers held up.